**Recognizing `type: "claudeai-proxy"` (TypeScript Agent SDK)**

An MCP server config object whose `type` is `"claudeai-proxy"` and which carries a string `url` and a string `id` matches the TypeScript Agent SDK type `McpClaudeAIProxyServerConfig`. The required `id` sets it apart from the other URL-based shapes, `McpSSEServerConfig` (`type: "sse"`) and `McpHttpServerConfig` (`type: "http"`), which have a `url` but no `id`. Its complete shape is:

```typescript
{ type: "claudeai-proxy"; url: string; id: string }
```